Full Protocol mode is one of two modes offered by the clinical-trial-protocol skill in Anthropic's anthropics/healthcare GitHub repository. After the user selects "Full Protocol" from the main menu, the skill guides them through Steps 0-5 sequentially. It pauses once Step 4 (Protocol Operations) is done so that the draft protocol can be reviewed, and it generates the final protocol document when the user is ready. The skill's README warns that the resulting protocols are preliminary and do not constitute official FDA or IRB determination or approval.